The Claude Haiku 3.5 and Claude Haiku 3 migration to Claude Haiku 5.5 has two stages for Messages API code. Stage one is every change that a migration from Claude Haiku 4.5 requires, such as recounting tokens, removing `temperature`, `top_p`, and `top_k`, and replacing assistant prefill (a final assistant turn that the model continues). Stage two adds changes in six areas:

1. Model ID
2. Code execution tool version
3. Text editor tool version
4. Stop reasons
5. Trailing newlines in tool call string parameters
6. Prompts